"How portable is our monitoring?" the lead at a meal-kit delivery startup asks. One feature writes substitution notes with the Messages API, and another negotiates weekly menus as Managed Agents sessions. The team wants both visible as timelines wherever it hosts Claude.

The feature in question is OpenTelemetry tracing, a vendor-neutral standard that records requests as traces built from steps called spans. Two APIs have support listed, with different reach, and each covers all models where it appears.

The Messages API has it on seven platforms: the Claude API, Claude Platform on AWS, Amazon Bedrock, Amazon Bedrock (bedrock-runtime), Claude Models on Google Cloud (Anthropic managed), Claude Models on Google Cloud (Google managed) and Microsoft Foundry. Managed Agents has it on three: the Claude API, Claude Platform on AWS and Claude Models on Google Cloud (Anthropic managed).

Substitution notes are traceable on all seven. Tracing both features means choosing among those three.